A plateau in `/claude-api hillclimb`, the workflow that improves a Claude-powered app round by round against a fixed eval, has a specific sign: the test score stays inside the noise band for two or three consecutive rounds, even though each round's change should have helped. The noise band is the range within which score movement cannot be distinguished from chance. At this stage the easy content gaps have been filled, and the failures still left increasingly trace to the grader, the harness, the structure of the tuned artifact, or plain variance. Further content edits cannot move any of these.